# Troubleshooting: Finding a Session's Files, Repositories and Tool Settings

**Situation.** You work with Managed Agents on the Claude API and are unsure where a session's file was mounted, which branch it uses, or how its tools are configured.

**First step.** Fetch the session with the beta endpoint `GET /v1/sessions/{session_id}`. The one path parameter, `session_id`, is a string, and the returned `BetaManagedAgentsSession` object contains the fields checked below.

**Check 1: where is the file?** Open `resources` and find the entry with `"type": "file"`. Compare its `file_id` with the file you intended and read `mount_path`. In the example response the file is at `/uploads/receipt.pdf`.

**Check 2: which repository and branch?** An entry of type `github_repository` gives a `url` and a `checkout`:

```json
{
  "id": "sesrsc_011CZkZCKr6eXym1gWMPdQiu",
  "mount_path": "/workspace/example-repo",
  "type": "github_repository",
  "url": "https://github.com/example-org/example-repo",
  "checkout": {"name": "main", "type": "branch"}
}
```

Both kinds of resource have IDs that begin with `sesrsc_`.

**Check 3: is this the agent you expected?** The session carries its agent's configuration in `agent`, whose `type` is `"agent"`. Confirm `id` (an `agent_...` value), `name`, `version` and `description`, then read the `system` prompt. The same object holds `model`, `tools`, `skills`, `mcp_servers`, `multiagent` and `execution_identity`, the last of which is `{"type": "service_account"}` in the example.

**Check 4: what are the tool settings?** Inside `agent.tools`, the example shows a toolset of type `agent_toolset_20260401`. Look at its `default_config`, which there has `enabled: true` and `permission_policy: {"type": "always_ask"}`. Inspect the toolset's `configs` array as well; it is empty in the example.